**Attaching, opening or linking an artifact from a Claude Code session**

To bring an artifact into your current Claude Code session, view it in a browser, or grab its link, start from the list of your artifacts. That list covers both what you own and what others have shared with you, and the command that displays it is `/artifacts`. You will find this command in the places where artifacts themselves are available.